**Comparison: what differs and what stays the same between the Workers and Express MCP scaffolds**

The `build-mcp-server` skill, part of Anthropic's mcp-server-dev plugin, offers an Express scaffold for an MCP (Model Context Protocol) server in `remote-http-scaffold.md`, and a separate scaffold for Cloudflare Workers. They share a programming interface but are separate starting points.

| Aspect | Cloudflare Workers scaffold | Express scaffold |
|---|---|---|
| Runtime | Workers-native | A different runtime |
| Recommended when | You just want the server live | You need portability across hosts |
| Tool registration | `registerTool()` | `registerTool()` |
| Server object | `McpServer` | The identical `McpServer` |

The runtime row carries a warning. The Workers scaffold is not a deploy target for the Express one. A Workers project begins from Cloudflare's own template:

```bash
npm create cloudflare@latest -- my-mcp-server \
  --template=cloudflare/ai/demos/remote-mcp-authless
```

Here `my-mcp-server` is only a sample project name. The command fetches a minimal project that includes two dependencies, `agents` and `zod`, together with a `wrangler.jsonc` that works as delivered.

That configuration file contains a block for Cloudflare's Durable Objects. The skill labels the block boilerplate. `McpAgent`, the Cloudflare wrapper that the server class extends, uses Durable Objects to hold session state, and the developer has no direct dealings with them.

The shared ground is the tool code. The `remote-mcp-authless` template arrives with a calculator example in `src/index.ts`, and the developer swaps it for real tools by calling `registerTool()` just as in the Express scaffold.